Once a native application is registered in the identity provider, a self-hosted Claude Managed Agents server still has to be told about it before developers can log in from a terminal. The administrator edits the provider's entry under `auth.issuers` in the settings file and then restarts the servers. The edit adds `login_client_id` and `login_scopes`, shown here at the end of an Okta entry:

```yaml
auth:
  issuers:
    - name: okta
      issuer_url: https://login.example.com/oauth2/default
      audiences: [api://cma-server]
      roles:
        - group: cma-admins
          role: admin
        - group: "eng-*"
          role: developer
      login_client_id: 0oa1b2c3d4e5f6g7h8i9
      login_scopes: [openid, cma-server.access]
```